**How to prepare audio and libraries for a Zoom Video SDK app on Linux**

These steps follow the video-sdk/linux skill in the partner-built Zoom plugin from Anthropic's knowledge-work-plugins repository. In the skill's suggested order for newcomers, environment setup is the fourth stage. It comes after reading the SDK architecture pattern, learning that Linux is raw data only with no Canvas API, and implementing the JWT and session join. Feature work follows it.

**1. Install and configure PulseAudio.** The SDK's raw audio functions require PulseAudio, and the skill labels its setup the most common issue. Install the package and write two lines into `~/.config/zoomus.conf`:

```bash
sudo apt install -y pulseaudio
mkdir -p ~/.config
echo "[General]" > ~/.config/zoomus.conf
echo "system.audio.type=default" >> ~/.config/zoomus.conf
```

**2. Put the bundled Qt5 libraries in place.** The SDK ships specific Qt5 versions and needs those, so the system Qt5 is the wrong choice. Copy them from the SDK package, then create symlinks in the destination directory:

```bash
# Copy from SDK package
cp -r samples/qt_libs/Qt/lib/* lib/zoom_video_sdk/

# Create symlinks
cd lib/zoom_video_sdk
for lib in libQt5*.so.5; do ln -sf $lib ${lib%.5}; done
```

**3. Add virtual audio if the app runs headless.** Docker containers and other headless environments have no audio devices. An app running there needs a virtual speaker and a virtual mic, and both must be set before the session is joined:

```cpp
session_context.virtualAudioSpeaker = new VirtualSpeaker();
session_context.virtualAudioMic = new VirtualMic();
```